People who choose to decline and people who are unable to approve the request both return to the app with the same error in signing in with Claude, a Beta Service. For that reason, the app's message should state that the sign-in didn't complete without attributing a decision to the person, and the app should make a different login method available. The error that triggers this handling is `access_denied` on the redirect.